**Two executives on the Bain & Company and Anthropic partnership**

When Bain & Company and Anthropic announced their partnership on August 25, 2026, an executive from each firm commented, and the two stressed different things.

**Bain's view: what each side brings.** Philippe d'Arabian, Executive Vice President and Global Head of Partnerships at Bain & Company, described the arrangement as a pairing of assets: "Our partnership with Anthropic brings together its frontier AI technology with Bain's deep strategic and industry expertise to help clients turn the potential of AI into meaningful business results."

**Anthropic's view: what Bain's adoption shows.** Steve Corfield, global head of business development and partnerships at Anthropic, drew on Bain's own use of Claude: "More than 7,000 Bain employees were actively using Claude within weeks of the firm-wide deployment. The speed and breadth of that adoption signal what's possible when the right technology is paired with the expertise to deploy it effectively, and that's exactly what this partnership delivers for Bain's employees and clients."

**Where they meet.** D'Arabian looks toward client results, while Corfield cites Bain's internal adoption as evidence. Both describe technology joined with expertise, which matches what the partnership offers clients: Claude models combined with Bain's cross-industry experience in business transformation and AI deployment. Bain's digital teams include more than 1,500 AI, data, analytics, architecture, and engineering experts, who work alongside the firm's industry and capability practices.